The product-management plugin from Anthropic's knowledge-work-plugins repository is designed primarily for Cowork, Anthropic's agentic desktop application, and also works in Claude Code. Its README advises: "Connect your project management and communication tools for the best experience." Connecting tools is a recommendation, and the README names a fallback. Where nothing is connected, the user provides the context manually.